**We added prompt caching to our Claude integration months ago, and I just trust that it works. Is there a way to know?**

Measure it with the Usage and Cost Analytics API, if your organization has a credential for it. The real cache hit rate is `cache_read_input_tokens` set against uncached input (`uncached_input_tokens`) in the rows from `GET /v1/organizations/analytics/usage`. The same measured profile answers three more questions directly: how much traffic already uses the batch tier, how input balances against output, and where spend concentrates by model, key and workspace. Claude Enterprise organizations can't split by key, workspace or service tier. The reports span the whole organization, so confirm that the traffic you're reading belongs to your integration.